The person who maintains a game studio's metrics dashboards only wants team-wide totals for Claude Code usage. Each data point he receives carries one label identifying the account and another identifying the individual session, and he has been stripping both out with a processing rule of his own.

Claude Code can omit them before export. By default it includes the account UUID and the session ID in OpenTelemetry metric and event attributes, and each has its own environment variable. `OTEL_METRICS_INCLUDE_ACCOUNT_UUID` set to `false` excludes the account UUID, and `OTEL_METRICS_INCLUDE_SESSION_ID` set to `false` excludes the session ID. The two are separate switches, so he could drop one and keep the other. To drop both on macOS, Linux, or WSL:

```bash
export OTEL_METRICS_INCLUDE_ACCOUNT_UUID="false"
export OTEL_METRICS_INCLUDE_SESSION_ID="false"
claude
```

Adding those `export` lines to `~/.bashrc` or `~/.zshrc` applies them to every session.